**Q: The description for my Agent Skill says "Helps with documents." It passes validation, so is it good enough?**

Passing validation is a lower bar than being effective. The `description` field in the `SKILL.md` frontmatter should be specific, include key terms, and cover two things: what the Skill does and when to use it. "Helps with documents" is vague on the first and silent on the second.

A stronger version for a PDF Skill might read: "Extracts text from PDF files and fills PDF forms. Use when the user asks to read a PDF or complete form fields." That wording names the operations, carries key terms such as PDF and form fields, and states the trigger. At startup only each Skill's name and description are pre-loaded, so this text needs to carry that information.